`type: "document"` is the content block type that carries an uploaded PDF or text document into a Claude Messages API request. For a file stored with the Files API, the block's `source` has `type: "file"` and a `file_id` equal to the `id` returned by the upload. In this TypeScript block, `uploaded` is the result of `client.files.upload`:

```typescript
{
  type: "document",
  source: { type: "file", file_id: uploaded.id },
}
```

The Files API is out of beta and is not available on Amazon Bedrock or Google Vertex AI.